**I learn way better by poking at something that already exists than by reading reference pages. Is there sample code somewhere showing whole apps made with the Claude Agent SDK?**

Yes. Example agents live in the GitHub repository `anthropics/claude-agent-sdk-demos`, at https://github.com/anthropics/claude-agent-sdk-demos. They are demo apps intended for local development, so approach them with that purpose in mind.

The Agent SDK is the library that embeds Claude Code's agent in your own Python or TypeScript application. If you later want to build one yourself step by step, the Agent SDK Quickstart in the Claude Code docs covers installing the SDK, setting your API key, and creating a bug-fixing agent.